**Q: Who uses Bubble, and for what kinds of apps?**

According to Bubble's listing in the Claude marketplace, founders and teams use it, and more than 6 million builders use it in total. That figure is Bubble's own claim. The listing names four kinds of apps that founders and teams build on the platform: SaaS products, marketplaces, client portals and internal tools. Bubble is a visual builder for web and native mobile apps, and its plugin lets you build those apps from Claude through the Bubble MCP, a beta connection that lets Claude work in your Bubble account.